Five of the six platforms that offer Claude Opus 4.6 identify it as `claude-opus-4-6`. They are the Claude API, Microsoft Foundry, Claude Platform on AWS, Claude Models on Google Cloud (Google managed), and Claude Models on Google Cloud (Anthropic managed). The sixth platform, Amazon Bedrock (bedrock-runtime), does not share this model ID and has its own Bedrock-style string for the same model.